**Queue figures from a Google Cloud project**

A data engineer named Sunita works at an agricultural sensor company that reaches Claude through Google Cloud (Anthropic managed). She wants to see how many jobs are waiting in one environment, and she is unsure where her project and workspace belong in the request.

For the beta Get Queue Statistics call on Google Cloud (Anthropic managed), both go in the URL, ahead of the `/v1/environments/{environment_id}/work/stats` path. Authentication uses an access token printed by gcloud:

```bash
curl https://claude.googleapis.com/v1/projects/$ANTHROPIC_GOOGLE_CLOUD_PROJECT/locations/global/workspaces/$ANTHROPIC_GOOGLE_CLOUD_WORKSPACE_ID/invoke/v1/environments/$ENVIRONMENT_ID/work/stats \
    -H 'anthropic-version: 2026-10-21' \
    -H 'anthropic-beta: managed-agents-2026-04-01' \
    -H "Authorization: Bearer $(gcloud auth application-default print-access-token)"
```

Sunita sets the project, workspace and environment variables, keeps the `locations/global` and `invoke` segments as written, and lets the shell substitute the token into the `Authorization` header. The call returns that environment's work queue statistics.